Jonah builds internal tooling in TypeScript for a payments team. After moving to the renamed Anthropic SDK, he wants his refactoring helper to run with the same built-in instructions it had before. He started reconstructing them from memory in a long string, which is slow and unlikely to match.

The TypeScript Claude Agent SDK offers those instructions as a preset, a named ready-made system prompt. Since v0.1.0 the SDK uses a minimal system prompt by default, whereas v0.0.x (the Claude Code SDK) used Claude Code's. To get Claude Code's system prompt, Jonah sets `systemPrompt` in `options` to an object with `type: "preset"` and `preset: "claude_code"`:

```typescript
import { query } from "@anthropic-ai/claude-agent-sdk";

const presetResult = query({
  prompt: "Hello",
  options: {
    systemPrompt: { type: "preset", preset: "claude_code" }
  }
});
```

He deletes the hand-written reconstruction and uses this option instead.